**Chatty question: I typed "go ahead and /deploy to staging" in Claude Code. Is that the same as running the skill? And how do I talk about it without setting it off?**

It's not the same. When a skill's slash name comes after plain text, as a separate word with no punctuation attached, Claude Code runs nothing directly. The name counts as your permission for that one message. Claude can run the skill while it responds, and it judges from your wording whether you actually asked it to. A direct run needs the name at the start of the message, as in `/deploy staging`.

To discuss the skill without permitting a run, leave off the slash and write `deploy` rather than `/deploy`.